An engineer on an internal tools team notices that Claude asked for several employees' expense reports in one reply. She wonders whether to send each report back in its own message.

The traditional tool calling loop in the Claude Cookbook, written with the Anthropic Python SDK, gathers them. It builds one `tool_result` block (a tool's output, tagged with the request's ID) for each tool use block in the response, collects the blocks in a list, and appends that list as a single user message before calling the Claude API again:

```python
messages.append({"role": "assistant", "content": response.content})
tool_results = []
for block in response.content:
    if isinstance(block, (BetaToolUseBlock, ToolUseBlock)):
        result = tool_functions[block.name](**block.input)
        tool_results.append({
            "type": "tool_result",
            "tool_use_id": block.id,
            "content": str(result),
        })
messages.append({"role": "user", "content": tool_results})
```

The last line sits outside the `for` loop, so it runs once per response. `tool_functions` is a dict of tool names to functions.